**Q: Wrote a skill. Where does it go so teammates get it?**

For Claude Code there are two routes. The first is to put the skill folder in the repo at `.claude/skills/<name>/`, so it ships with the code. A skill named secure-api-review would have its instructions here:

```text
.claude/skills/secure-api-review/SKILL.md
```

The second is to distribute it organization-wide through a plugin. The routes also differ in how updates arrive. Engineers receive a changed repo skill when they pull the repo. With a plugin, you release a new version and have an admin turn on auto-update, which is off by default for a marketplace you host.